Marta leads engineering at a logistics company whose code lives on a GitHub instance that the company runs itself, at `github.example.com`. Her developers want to use Claude Code, and she assumes it only works with repositories on github.com, so she is considering mirroring a few projects there.

She doesn't need a mirror. Claude Code supports GitHub Enterprise Server (GHES), the self-managed edition of GitHub, which lets an organization use Claude Code with repositories on its own instance instead of github.com. The support covers cloud sessions, code review and plugin marketplaces.

The condition to check first is the plan: GHES support is available for Team and Enterprise plans. If Marta's Claude organization is on one of them, someone with the Owner or Primary Owner role connects the instance under **Organization settings > Git providers**.